Whether an older computer use integration survives the move to Claude Fable 5.2 or Claude Mythos 5.2 comes down to where it runs. On all platforms but one, declaring the earlier `computer_20251124` tool triggers a 400 error, and the `computer_toolset_20260801` toolset is the way forward. The platform that still takes the earlier tool on both models is Amazon Bedrock. Its InvokeModel API expects `computer-use-2025-11-24` as an entry in a request body array named `anthropic_beta`.